**Handing Claude a whole job for the first time**

Aisha, a school administrator on a paid Claude plan, wants a formatted parent handbook produced without going back and forth prompt by prompt. Claude Cowork fits, and it starts from the same message box as chat:

1. Open Claude at claude.ai, in the Claude Desktop app, or in the Claude mobile app.
2. Select "Cowork" in the message box.
3. Describe the task.
4. Review Claude's approach, then let it run.

If her message box shows no "Chat" and "Cowork" options, she has the new Claude experience and skips step 2, since every conversation there can take on a Cowork task. Web and mobile access covers Pro, Max, Ultra, and Team plans (in beta on Team), plus Enterprise plans when an owner enables it.